**Q: So I installed Claude for Desktop a while ago, and I don't see anything about MCP anywhere in the window. Is there a switch I'm missing?**

The MCP (Model Context Protocol) UI elements show up in Claude for Desktop only when at least one server is properly configured. First make sure the app is updated to the latest version. Then add your server under the `mcpServers` key of the app's configuration file, `claude_desktop_config.json`:

```json
{
  "mcpServers": {
    "weather": {
      "command": "node",
      "args": ["/ABSOLUTE/PATH/TO/PARENT/FOLDER/weather/build/index.js"]
    }
  }
}
```

This entry is for a Node server named "weather" on macOS or Linux. Save the file and restart Claude for Desktop.